**Self-test: four mistaken assumptions about the Claude Admin API**

The Claude Admin API manages an Anthropic organization through paths under `/v1/organizations/*`. Each statement below is wrong. Work out why before reading the correction. SDK calls use Python spelling and need a release from August 26, 2026 or later.

**"Rate limits can be read only for the organization as a whole."**
A single workspace has its own report. `GET /v1/organizations/workspaces/{id}/rate_limits` returns it, as do `client.beta.organization.workspaces.rate_limits.list(workspace_id)` and `ant beta:organization:workspaces:rate-limits list`. The list supports pagination.

**"Usage and cost data always require raw HTTP."**
That holds for the legacy usage and cost reports, which are still supported but absent from the SDKs. The beta Usage and Cost Analytics API is in both tools: `client.beta.organization.analytics.usage.list` and `client.beta.organization.analytics.cost.list` in the SDK, `ant beta:organization:analytics:usage list` and `ant beta:organization:analytics:cost list` in the CLI. Its paths are `/v1/organizations/analytics/usage` and `/v1/organizations/analytics/cost`. It is separate from the Claude Enterprise Analytics API, although the two share the `.analytics` accessor.

**"Every Admin API resource has an `ant` command."**
External keys for customer-managed encryption (CMEK) have none listed. They are handled at `/v1/organizations/external_keys`, or through `create` and `validate` on `client.beta.organization.external_keys`.

**"The external-key accessor attaches a CMEK key to a workspace."**
The workspace accessor does. The link is set by updating the workspace and passing `external_key_id`:

```python
client.beta.organization.workspaces.update("<workspace-id>", external_key_id="ekey_...")
```